`_gaps` is a sheet in the spreadsheet that the `/claim-chart` skill produces; the skill ships in the litigation-legal plugin of Anthropic's claude-for-legal repository. The sheet lists every row whose state is `gap`, `needs-evidence` or `needs-discovery`, along with what is still needed for it. Patent mode alone adds two more sheets: `_claim-parse`, which holds the decomposition of the claim into elements, and `_constructions`, which holds disputed terms and the constructions assumed for them.